A backend engineer named Tobias is writing a small wrapper around his company's Claude Tag administration. He already knows which link between a Bundle and a Slack channel he wants removed, but he is unsure which HTTP method and address to put in the wrapper.

The operation is Detach Bundle, a beta organization endpoint of the Claude API. It uses the `DELETE` method on this path:

```
DELETE /v1/organizations/claude_tag/bundles/{bundle_id}/targets/{target_id}
```

Both identifiers go in the path. `bundle_id` names the Bundle and starts with `capp_`. `target_id` names the Bundle Target, meaning the attachment of that Bundle to a Slack channel or Slack workspace, and starts with `btgt_`. Tobias sends the request to `https://api.anthropic.com`, and a successful call answers with HTTP 200 and an object whose `type` is `"bundle_target_deleted"`.